**Reviewing a teammate's streaming handler for Claude Opus 4.6. They cite the fine-grained tool streaming notes on strict inputs. Valid reference?**

Not for that model. Both the "Streaming messages" guide and the "Fine-grained tool streaming" guide include notes on strict tool inputs, meaning the inputs of tools defined with `strict: true`. Those notes describe only models later than Claude 5.5.

Claude Opus 4.6 falls under the earlier group for structured outputs and strict tool use: Claude Mythos Preview and every model with a version number of 5.5 or lower. A Claude API handler for Claude Opus 4.6 shouldn't be justified by those notes. They do become the right reference once the request names a model later than Claude 5.5.